`onAudioData`, `onShareData` and `onVideoData` are the `@zoom/rtms` client callbacks for audio, screen share and video in the partner-built Zoom plugin's RTMS SDK Quickstart. The audio and screen share callbacks take `(buffer, timestamp, metadata)`. The video callback adds a `trackId` argument before `metadata`, and its buffer contains H.264 NAL units or JPG/PNG frames.

```javascript
client.onAudioData((buffer, timestamp, metadata) => {
  console.log(`Audio from ${metadata.userName}: ${buffer.length} bytes`);
});

client.onVideoData((buffer, timestamp, trackId, metadata) => {
  console.log(`Video from ${metadata.userName}: ${buffer.length} bytes`);
});

client.onShareData((buffer, timestamp, metadata) => {
  console.log(`Screen share from ${metadata.userName}: ${buffer.length} bytes`);
});
```